**A session that should refuse to start**

With the proxy down, a new session launched at claude.ai/code in a Claude Code self-hosted environment should not start, and the text `the self-hosted agent proxy at` should appear in the session's error or the runner's log. Because taking the proxy offline can interrupt running sessions, save this test for the end and for a time when no other runner depends on the proxy. Bring the proxy back up when you finish. Runners with `SELF_HOSTED_RUNNER_SKIP_AGENT_PROXY_CHECK=1` are exempt. This is the final check that runners use the self-hosted Agent Proxy, in public beta.